A community theater's agent handles seat maps through a tool server run by a small outside company. That company ships new tools often. The volunteer developer is tempted to let everything run unchecked, but wonders what would happen to tools that don't exist yet.

In Claude Managed Agents (beta), the server's tools are configured through an `mcp_toolset` entry. A policy set in that entry's `default_config.permission_policy` covers the MCP server's tools, including tools the server adds later. If the policy is `always_allow`, a tool released next month also runs without a check.

Use `always_allow` only for an MCP server that you trust. The theater can choose `always_ask`, where each call waits for approval, or `auto`, where the Managed Agents server determines whether to allow, deny or ask. `auto` can run a call without approval.